**Q: Asked Claude on iPhone to add a reminder. No permission popup ever showed. Fix?**

When permission prompts don't appear in Claude for iOS, check three things. Start by confirming that the app for which Claude needs permissions, Reminders in your case, is installed and set up on your phone. Next, verify your iOS system permissions by navigating to **Settings > Privacy & Security**. Finally, ensure that Claude for iOS has the necessary permissions enabled; permissions such as Location, Calendar, and Reminders are listed in Settings > Claude. Not every feature prompts: drafting messages and emails requires no permissions, and writing calendar events can use the system UI without one.